**Our company runs on a cloud provider's AI platform. Can the Claude add-ins for Excel, PowerPoint, Word and Outlook connect through a third party like that?**

Yes. Those add-ins make up Claude for M365, and enterprise admins can deploy it with third-party platforms. There are four ways to connect: Amazon Bedrock, Google Cloud Vertex AI, Microsoft Foundry, or an LLM gateway. Being a Microsoft 365 product doesn't limit Claude for M365 to Microsoft Foundry, because the Amazon and Google Cloud platforms are options as well. This connection is part of the enterprise admin setup for the add-ins.